**Export and import between computers** in Claude for Government labels each exported zip file with the tenant's ID. A tenant is an agency's deployment of Claude for Government. When a member imports the file into Claude Desktop on another computer, the import checks that ID against the tenant the member is signed in to. The ID is a label, and the zip file itself is not encrypted.